**Is this a safe way to auto-detect the pagination style?** *My Python wrapper for the Claude API does:*

```python
scheme = "after_id" if "has_more" in body else "page"
```

It will misclassify some endpoints. The `has_more` boolean does belong to the `after_id`/`before_id` scheme, where Message Batches, Models and several Admin API endpoints return it with `first_id` and `last_id`. It isn't exclusive to that scheme, though. Some endpoints on the `page`/`next_page` scheme, which most Claude Managed Agents (beta) lists use, return `has_more` alongside `next_page`. Your check would pick `after_id` for an endpoint that continues through `page`. The exact pagination fields depend on the endpoint, so look them up on its reference page and set the scheme per endpoint.